A consolidation plan and a destination screenshot are two additions that improve Claude's draft of a pattern consistency audit in Claude Cowork, which compares existing uses of a design pattern. For the plan, the user adds this line to the prompt, and the audit becomes a design-system roadmap item:

```
if I should reuse one, list which other surfaces should migrate to it too
```

For the screenshot, the user drops in an image of where the pattern is going, so Claude weighs fit and not just precedent.